`CLAUDE_CODE_DISABLE_NONSTREAMING_FALLBACK` is a Claude Code environment variable for streaming failures. Claude Code has a non-streaming fallback that applies when a streaming request fails mid-stream, and setting the variable to `1` disables it. This is useful when a proxy or gateway causes the fallback to produce duplicate tool execution.

```bash
export CLAUDE_CODE_DISABLE_NONSTREAMING_FALLBACK=1
claude
```